Someone looking for further fields inside a permission option of the `bash` or `edit` tool will find none listed in the schema of Anthropic's Terraform provider. In the `anthropic_beta_agent` data source, which reads a Managed Agents agent, a path such as `tools.agent_toolset_20260401.configs.edit.permission_policy.auto` ends without child attributes. For both tools, that holds for all three options under `permission_policy`: `auto`, `always_allow` and `always_ask`.